**Symlinks and hard links at tracked paths in Claude Code**

When a tracked path is a symlink or a hard link, Claude Code, as of version 2.1.216, will not restore or delete a file through that link while rewinding. Such paths are skipped, and the number of skipped paths is reported to the user. The command whose behavior changed in that release is `/rewind`.